**How would I explain a 12-month liability cap and "no termination for convenience" to a department head who hates legal jargon?**

Anthropic's claude-for-legal repository has a commercial-legal plugin whose stakeholder-summary skill includes a table of such translations. For "Liability capped at 12 months fees" it offers: "If they break something, the most we can recover is a year's worth of what we paid them." So the ceiling on recovery equals one year of payments to the vendor.

For "No termination for convenience" the translation reads: "Once we sign, we're locked in for the full term — we can't just cancel if we stop using it." The customer stays bound until the term ends, even if the team has abandoned the service.